Midway through tuning a travel-itinerary agent, a developer sees the eval score jump and later discovers that the grader had been loosened. She wants such edits caught, and wonders how far a check can protect her.

The eval runner in the `/claude-api hillclimb` workflow has a gate for this. Harness files (the runner script, the grader and anything the eval command executes) are listed in `_state.json.harness_paths`. When one has changed since she last ran the runner with `--approve-harness`, the runner won't start. An unreviewed edit therefore surfaces as a stopped round, where otherwise it would have produced a silently different eval.

The gate has a limit: it only detects changes to the files it digests, so an unlisted helper script goes unnoticed. She lists every file the eval command executes. The boundary itself is the session allowlist for the runner command.